The llms.txt file of Claude Platform is a documentation index optimized for LLMs (large language models). It is available at https://platform.claude.com/llms.txt, directly at the root of the platform.claude.com domain. Anthropic lists llms.txt among its resources for AI ingestion, which are documentation formats prepared for AI models to take in.